**Can Claude Code take its system prompt from a file? Also, unrelated, does it read PDFs?**

Yes to both, with one condition on the first. Claude Code 1.0.55 added this option:

```
--system-prompt-file
```

It overrides the system prompt, and it was added for print mode, so that is the mode in which the changelog says the override applies. PDF handling came three version numbers later: Claude Code 1.0.58 added support for reading PDFs. The two features are independent, with the system prompt option dating from 1.0.55 and PDF reading from 1.0.58.